**`required` in a strict `input_schema`**

The `required` list of a strict Claude API tool does not have to name every property. This Python SDK definition declares three properties and requires two, leaving `passengers` optional, while `"additionalProperties": False` is still set:

```python
{
    "name": "search_flights",
    "strict": True,
    "input_schema": {
        "type": "object",
        "properties": {
            "destination": {"type": "string"},
            "departure_date": {"type": "string", "format": "date"},
            "passengers": {
                "type": "integer",
                "enum": [1, 2, 3, 4, 5, 6, 7, 8, 9, 10],
            },
        },
        "required": ["destination", "departure_date"],
        "additionalProperties": False,
    },
}
```

A function behind this tool should be ready for calls that omit `passengers`.